**Which key do I need to download a plugin archive from Anthropic's Plugins API?**

The Download Plugin Version Archive endpoint (`GET /v1/organizations/plugins/{plugin_id}/versions/{version}/content`) takes either of two credential types:

- an Admin API key that has the `read:plugins` scope or the `read:org_audit` scope
- a Compliance Access Key that has the `read:compliance_org_data` scope

The second option carries a condition: `read:compliance_org_data` is accepted only while the Compliance API is enabled. If it isn't enabled, use an Admin API key with one of the two scopes above. The Plugins API itself is open only to Claude Enterprise organizations, and not to those with HIPAA readiness enabled.